**Q: Our MCP tool returns files by reference. For ordinary calls we read `resourceLinks` on `UserMessage.tool_use_result` in the Python Agent SDK. What's the equivalent once the CLI backgrounds the call, and which versions do we need?**

The equivalent is the `resource_links` key. When a long MCP tool call that the Claude Code CLI moved to the background finishes, you get a `TaskNotificationMessage`. If its status is `"completed"`, the CLI adds `resource_links`, which lists the files the tool returned by reference. The entries and the limits are the same as those of `resourceLinks` on `UserMessage.tool_use_result`. Read it with `message.data.get("resource_links")`.

You need Python Agent SDK 0.2.150 or later and Claude Code v2.1.257 or later. The CLI bundled with that SDK version already meets the Claude Code requirement.